**Where do the token savings come from?**

*People keep telling me programmatic tool calling is cheaper on tokens. The tools return the same data either way, so I don't see how.*

The data goes somewhere different. In this Claude API feature, Claude writes a script that calls your tools in a code execution container (tool version `code_execution_20260120` or later). Three things cut token use:

- Tool results stay out of Claude's context, which receives only the code's final output.
- Filtering, aggregating and similar transformations run as code and consume no model tokens.
- Several tool calls share one code execution, which has less overhead than a separate model turn for each.

As an illustration, invoking 10 tools directly takes roughly 10 times the tokens of invoking them from code and returning a summary.